**Q: Rivet webhook URL. Needs `/zoom/events` on the end, yes?**

Yes. According to the sample validation done by the Rivet SDK skill in the partner-built Zoom plugin for Claude (GitHub repository anthropics/knowledge-work-plugins), Zoom Rivet webhook callbacks require the `/zoom/events` endpoint suffix. The skill records this as required, among the lifecycle patterns it confirmed in Zoom's Rivet repositories:

```
/zoom/events
```

In an app with several modules, the port deserves a check too, since the same validation found that multi-module samples assign a unique port to each module. The skill added webhook endpoint mapping to its guidance alongside multi-module port segregation.